# Troubleshooting: Setup Questions About a Claude Custom Connector

These entries are for developers of a remote MCP (Model Context Protocol) server that customers add to Claude by URL as a custom connector.

## "The dialog has a client secret field, but you never gave me a secret."

The OAuth client secret is optional in Claude's custom connector dialog. A customer needs one only when your authorization server requires confidential-client authentication, in which the client proves itself with a secret. If your server has no such requirement, tell the customer to leave the secret out. On your side, ask for a client secret from confidential clients only.

## "I registered an OAuth client with you. Where does the client ID go?"

It goes into the dialog that the customer sees while adding the connector. Claude then uses that ID to identify itself to your authorization server. A customer-registered ID is an alternative to the two routes that need no advance registration, which are the Client ID Metadata Document (CIMD) and Dynamic Client Registration (DCR).

## "Our firewall admits only known addresses."

Anthropic provides a list of its outbound IP addresses. When firewall rules or conditional access stand in front of your server and you need to allowlist Anthropic, build the allowlist from that list.

## "How can I see the problem myself?"

Add your own server to Claude as a custom connector and exercise the auth flow. While doing so, remember the time limits: Claude waits up to 10 seconds for your OAuth discovery, registration, and token endpoints, and up to 30 seconds for refresh token requests. A later response counts as a failure.